An agent in Claude Managed Agents (beta) can have MCP servers configured on it, and a cloud environment with `limited` networking does not open their endpoints automatically. One switch grants outbound access to those configured endpoints without each host being added to the `allowed_hosts` list. The switch is off unless the developer turns it on, since its default value is `false`. Its name is `allow_mcp_servers`, set inside `networking`; the Java SDK spells it `allowMcpServers`, PHP `allowMCPServers`, C# `AllowMcpServers`, and Go `AllowMCPServers`.